# Worked Example: Tracing a `batch_tool` Call with the Anthropic Python SDK

This trace applies the batch tool pattern from the Claude Cookbook (March 5, 2025). `batch_tool` is a tool definition described as "Invoke multiple other tool calls simultaneously". It is listed next to the regular definitions `weather_tool` (`get_weather`) and `time_tool` (`get_time`), not instead of them.

```python
response = client.messages.create(
    model="claude-sonnet-5-5",
    messages=MESSAGES,
    max_tokens=1000,
    tool_choice={"type": "auto"},
    tools=[weather_tool, time_tool, batch_tool],
)
```

`auto` is the default `tool_choice`. With parallel tool use left on, Claude can call any of the three tools, or several in one turn.

Suppose the response uses `batch_tool`. Its `input_schema` requires an `invocations` array whose items are objects with two required strings, `name` for the tool to invoke and `arguments` for its arguments:

```python
tool_input = {"invocations": [
    {"name": "get_weather", "arguments": '{"location": "San Francisco, CA"}'},
    {"name": "get_time", "arguments": '{"location": "San Francisco, CA"}'},
]}
```

Each `arguments` value is JSON text, so it is parsed before dispatch, and the outputs are joined into one string.

```python
import json

def process_tool_call(tool_name, tool_input):
    if tool_name == "get_weather":
        return f"The weather in {tool_input['location']} is 72 degrees and sunny."
    elif tool_name == "get_time":
        return f"The time in {tool_input['location']} is 12:32 PM."
    raise ValueError(f"Unexpected tool name: {tool_name}")

def process_tool_with_maybe_batch(tool_name, tool_input):
    if tool_name == "batch_tool":
        results = []
        for invocation in tool_input["invocations"]:
            results.append(
                process_tool_call(invocation["name"], json.loads(invocation["arguments"]))
            )
        return "\n".join(results)
    return process_tool_call(tool_name, tool_input)
```

Results return the same way as for ordinary parallel calls. Gather the `tool_use` blocks, append the assistant content, and add one user message of `tool_result` blocks.

```python
tool_calls = [block for block in response.content if block.type == "tool_use"]
MESSAGES.append({"role": "assistant", "content": response.content})
MESSAGES.append({"role": "user", "content": [
    {"type": "tool_result", "tool_use_id": tool_call.id,
     "content": process_tool_with_maybe_batch(tool_call.name, tool_call.input)}
    for tool_call in tool_calls
]})
```

For the input above, one `tool_result` carries two lines, the weather sentence followed by the time sentence.